Claude Models on Google Cloud (Google managed), meaning Claude on Google Vertex AI, defines its own endpoints, its own request format and its own feature set, and code reaches it with the `AnthropicVertex` client. The Anthropic managed offering on Google Cloud works differently. It takes the Claude API's request bodies, streams and responds the way the Claude API does, and uses the same `anthropic-version` and `anthropic-beta` headers. Its URL, however, is not the Claude API's URL.